**SEP-1330: how the schemas were validated**

SEP-1330 is the Model Context Protocol (MCP) proposal, created 2025-08-11, that reworked enum schemas for elicitation. Its authors relied on stored validations in the JSON Schema Validator at jsonschemavalidator.net, and they ran two kinds of check. First, every example instance schema in the proposal was validated against the proposed `EnumSchema` meta-schema, which is a schema that describes what other schemas may look like. Second, valid and invalid values were checked against those same example schemas.